One `unset` command clears three environment variables from the terminal where you run Docker Compose commands for a self-hosted Claude Managed Agents upgrade:

```bash
unset ANTHROPIC_BASE_URL ANTHROPIC_API_KEY ANTHROPIC_AUTH_TOKEN
```

Skip it, and Compose passes any values that these variables hold to your server. The server then uses those values for its model calls. Run the command as part of setting up that terminal, before you drain sessions and stop the sandboxes.